`CreateSyncRequest` and `GetSync` are the two sync operations in the Knowledge Management group of the Zoom Virtual Agent API. The first creates a sync request with a POST, while the second gets a sync with a GET on a path that adds the `{syncId}` parameter. The Virtual Agent reference in the partner-built Zoom plugin for Claude lists them this way:

```
POST /km/kbs/{kbId}/sync            CreateSyncRequest
GET  /km/kbs/{kbId}/sync/{syncId}   GetSync
```